For SQL work on a dbt project from inside Claude, the dbt plugin in the Claude marketplace supplies a pair of tools. One is named `text_to_sql` and the other `execute_sql`. Both sit among the 24 tools named on the plugin's listing, which describes the plugin as a way to "Explore, query, and build with dbt projects."